A developer at a property management firm built a search tool over lease agreements and maintenance policies. It queries a vector index (matching by meaning) and a BM25 index (matching by keywords), then merges the two result lists. Staff complain that the passage they need is usually in the list but seldom at the top.

The fix is re-ranking with Claude, a post-processing technique taught in the Claude Academy course on Claude with Google Cloud's Vertex AI. Re-ranking adds one step after the hybrid search. Instead of handing the merged vector and BM25 results straight to the user, the application passes them through an LLM such as Claude, which reorders them intelligently. Both indexes and the merge stay as they are. The extra step can significantly improve retrieval accuracy, though each search then waits for and pays for an additional LLM call.